**Q: Before I pitch RAG to my team for our Claude app, what extra engineering are we signing up for?**

Retrieval Augmented Generation (RAG) introduces complexity that you, the developer, have to manage. Two pieces are required. One is a preprocessing step that splits your documents into chunks, the smaller pieces that can later be placed in a prompt to Claude. The other is a search mechanism that finds the chunks relevant to each user question. Neither is needed if you simply put the whole document into one prompt. Your team will also have to choose among several ways of chunking text, and keep in mind that retrieved chunks might not contain all the necessary context.